**`opening… · esc to cancel` stuck forever in Claude Code before v2.1.247**

This status could stay on screen indefinitely when you opened a background session in Claude Code versions before v2.1.247. The cause was a dead terminal host process, the process running the session's terminal, that passed every liveness check the background service ran. In the same situation, `claude attach <id>` kept waiting and reported no error.